**Our agent uses a spreadsheet skill from Anthropic plus one we made ourselves. Can I tell them apart in the agent data I get back after archiving?**

Look at the `type` of each skill. In the sample agent object returned by the beta Archive Agent endpoint for Managed Agents (`POST /v1/agents/{agent_id}/archive` in the Claude API), every `skills` entry has `skill_id`, `type` and `version`:

```json
"skills": [
  {"skill_id": "xlsx", "type": "anthropic", "version": "1"},
  {"skill_id": "skill_011CZkZFNu9hAbo3jZPRgTmx", "type": "custom", "version": "2"}
]
```

The Anthropic skill is marked `anthropic` and has the short ID `xlsx`, while the custom skill is marked `custom` and has an ID beginning with `skill_`. Both `version` values are strings in that sample.